**Getting 401 `authentication_error` from the Claude API since this morning, and the key shows as expired. How do I reactivate it?**

There's no way to reactivate it. Once a Developer API key passes its expiration, requests sent with it return a 401 `authentication_error`, and the only action left for that key is deleting it.

To get access back, create a new key on the API keys page of the Claude Console and replace the old value wherever your application reads it. For the SDK and the CLI, that can be the `ANTHROPIC_API_KEY` environment variable. Pick the new key's expiration with care, because it is also fixed at creation.